**Choosing the agent for dispatched sessions in Claude Code**

Which agent a session dispatched from `claude agents` uses can be set in a settings file or overridden with a flag, as of Claude Code 2.1.157. Passing `--agent <name>` takes precedence over the setting. The setting that `claude agents` started honoring for dispatched sessions in that release is the `agent` field of `settings.json`.